# Worked Example: Preparing for a Meeting with the ZoomInfo Connector for Claude

An account executive has a meeting next week with a prospective customer and has added the ZoomInfo connector from the Claude marketplace. Meeting prep is one of four uses that ZoomInfo's listing names for its deep account and contact research. The other three are deal reviews, stakeholder mapping and relationship intelligence.

**First question: what is known about this account and these people?** The connector's research combines ZoomInfo's market data with the user's own CRM (customer relationship management system) and conversation history, so the executive's preparation can draw on both. Its research and recommendation tools are `account_research`, `contact_research`, `conversation_intelligence`, `get_recommended_contacts`, `find_similar_contacts` and `find_similar_companies`.

**Second question: what has changed lately?** The executive asks Claude about recent activity at the company. The connector surfaces funding events, hiring trends, executive-change scoops and buying intent signals. ZoomInfo's claim on the listing is that this information reveals which accounts are in market right now. Among the connector's tools, `search_scoops`, `search_news` and `search_intent_signals` carry names for scoops, news and intent, and the tool list also includes `lookup` and `submit_feedback`.

**Putting it together.** The executive now has two kinds of material for the meeting: research that joins ZoomInfo's data to the team's CRM and past conversations, and signals such as a funding event or an executive change, if any have surfaced for that company.